Turning web research into a resume in Word format calls for a way to build Word documents from code. Resume Generator, the Claude Agent SDK demo in anthropics/claude-agent-sdk-demos that produces a 1-page resume for a named person, handles this part of the job with a library. The library it relies on for generating the Word file is `docx`.